`inference.metadata.user_id` changes the value of `metadata.user_id` on a self-hosted Claude Managed Agents server but can't remove the field. The setting, also available as `CMA_INFERENCE__METADATA__USER_ID`, holds one identifier that goes with every model call and is printed in the startup log. With nothing set, the label `cma-server` is sent. It applies to `anthropic` and `foundry`, and to `gateway` with `format: anthropic-messages`. Since the field has no off switch, a provider or proxy that rejects it causes all model calls to fail.